`status()`, `headers()` and `into_body()` are the methods on the value that a call returns when you chain `with_response()` onto it in the Anthropic Rust SDK (beta). The first gives the HTTP status and the second gives the response headers. The third yields the body, so for a Messages call `into_body().text()` produces the message text. `with_response()` goes before `.await`:

```rust
let response = client.messages().create(params).with_response().await?;
println!("{} {:?}", response.status(), response.headers());
println!("{}", response.into_body().text());
```